**Q: Our designer is mocking up an MCP App for Claude and wants real hex values for the main surfaces and body text, in both themes. What are they?**

These four color tokens, which are CSS custom properties that the host client passes to an MCP App, cover those basics:

| Token | Light mode | Dark mode |
| :- | :- | :- |
| `color-background-primary` | `#FFFFFF` | `#30302E` |
| `color-background-secondary` | `#F5F4ED` | `#262624` |
| `color-background-inverse` | `#141413` | `#FAF9F5` |
| `color-text-primary` | `#141413` | `#FAF9F5` |

Note that `color-background-inverse` and `color-text-primary` share the same pair of values. The hex codes suit a mockup. In the app's CSS, reference the token, as in `var(--color-background-primary)`, because the tokens adapt to light and dark mode automatically.